**`tool_result` in two variants, side by side (Python)**

`tool_result` is the Claude API block that carries a tool's outcome back to Claude. Success and failure share `type`, `tool_use_id` and `content`; only the `is_error` flag sets a failure apart. In this example, `block` is the `tool_use` block being answered, `result` is the tool's return value, and `exc` is a caught exception.

```python
# Success
{"type": "tool_result", "tool_use_id": block.id, "content": json.dumps(result)}

# Failure
{
    "type": "tool_result",
    "tool_use_id": block.id,
    "content": str(exc),
    "is_error": True,
}
```